Yesterday a parking-payments startup saved its answer to a flagged-message report as `answers/case.json` in its Amazon S3 bucket, and today the report is still open. The location is wrong.

In Enterprise Frontier Safeguards (beta), a Safety Case can be answered with a response file written to the bucket that holds your Safety Cases. The path depends on the storage provider:

```
Amazon S3:
review-responses/<case_id>.json

Google Cloud Storage bucket set up with the Terraform file from the Claude Console:
<organization ID>/review-responses/<case_id>.json
```

The developer should write the file to the S3 path, using the Safety Case's ID as the file name. Only a valid file counts as a response, so the contents need checking against Anthropic's rules for a valid file. If the Safety Case is still open a day after the file was written, the next step is Anthropic's guidance on why a Safety Case stays open.